Someone unable to attend a session live can still receive the recording from Anthropic, and nobody needs to sign up separately for each briefing, because registering a single time brings the details of all the sessions. This is how Anthropic handles registration for its webinar series for executives, "Claude in Production: Executive Briefings."